**Do I have to write my own tool loop to make Claude explore a codebase for bugs?**

*My plan was to loop on the Messages API and implement file-reading tools myself. Is there a shorter route?*

That work is required only on the raw Messages API, where an agentic find loop means a hand-written `while stop_reason == "tool_use"` loop plus custom file tools. The Claude Agent SDK removes both pieces. In Python you call `query()` once, and Claude Code runs the explore-read-reason loop on its own with its built-in tools:

```python
from claude_agent_sdk import ClaudeAgentOptions, query

options = ClaudeAgentOptions(
    allowed_tools=["Read", "Grep", "Glob"],
    disallowed_tools=["Bash"],
)
messages = query(prompt="Find memory-safety bugs in the target source tree.", options=options)
```

The Claude Cookbook vulnerability detection agent hunts memory-safety bugs in C this way. Pointing such an agent at a real target requires authorization to assess that code.